**New to this: our runner image has no GitHub CLI. Does that mean Claude can't open PRs or check CI?**

Not necessarily. In self-hosted environments (public beta on Team and Enterprise plans), Claude Code can supply a built-in `gh` when the runner image lacks the GitHub CLI, which lets Claude open pull requests, post comments and read CI results. Two conditions apply: the runner uses Anthropic-managed git, meaning the Anthropic git proxy enabled by `--use-anthropic-git-proxy`, and the image has Claude Code v2.1.287 or later. It is much narrower than the full CLI, since `gh api`, which calls GitHub's REST API, is its only command. Anthropic also decides per session whether it's served, so some sessions may have no `gh`.